"Unconfirmed" and "not supported" call for different plans when a service moves from the first-party Claude API to Anthropic's own AWS offering. A request that uses fast mode has to change, since Claude Platform on AWS does not support it. Cache diagnostics might work, but the feature's docs page omits the platform, so run a test first. Server-side `fallbacks` is also missing from its docs page's named platforms, and the approach on Claude Platform on AWS is to implement fallbacks through the SDK middleware.